`release_notes` should hold a different value for every build that you upload through the Claude Platform Plugins API. The value becomes evidence after a failed upload: when several runs share one key, or you do not know your `api_key_id`, you also compare the stored `release_notes` with what you sent. To run the comparison for a plugin, read the version that the plugin's `latest_version_id` names and take `release_notes` from there.